**Q: I upgraded `anthropic` to v1 and keep seeing `httpx2` mentioned. Is that a typo? I thought the Python SDK ran on `httpx`.**

It isn't a typo. The `0.x` releases used `httpx`, but in v1 the Anthropic Python SDK moved its HTTP layer to `httpx2`. The original `httpx` is no longer actively maintained, and `httpx2` is an API-compatible fork maintained by the Pydantic team. It is a drop-in continuation, with the same classes, the same behaviour, and security fixes included.

The two are still separate packages. Objects you build and pass to the SDK must come from `httpx2`, and the request and response objects you get back are `httpx2` types. Tools that patch the old `httpx` package silently stop seeing the SDK's requests until they are pointed at `httpx2`.